**Porting notes: taking Claude's long-document legal summarizer beyond Python**

Anthropic's legal summarization example for the Claude API includes a function for long texts that summarizes a document piece by piece and then merges the partial results. A team rewriting it in another language first needs its name there:

| Language | Function name |
| --- | --- |
| Python | `summarize_long_document()` |
| TypeScript, Go, Java | `summarizeLongDocument()` |
| PHP | `$summarizeLongDocument()` |
| C# | `SummarizeLongDocument()` |

Three behaviors of the Python version should survive the port.

**Slicing counts characters.** The helper measures the string's length and ignores tokens. Each piece holds up to 20,000 characters unless the caller changes `chunk_size`.

```python
def chunk_text(text, chunk_size=20000):
    return [text[i : i + chunk_size] for i in range(0, len(text), chunk_size)]
```

**The single-pass function is reused.** `summarize_document()` sends one text and a list of details to extract (such as the parties involved) to Claude in one request and returns the summary. The long-document function runs it on every piece and passes along its own `model` and `max_tokens`, which default to `"claude-opus-5-6"` (Claude Opus 5.6) and 16000.

```python
chunk_summaries = [
    summarize_document(chunk, details_to_extract, model=model, max_tokens=max_tokens)
    for chunk in chunk_text(text)
]
```

**The merge is one more request with those same two settings.** Here `client` is `anthropic.Anthropic()`, and `final_summary_prompt` is the string holding the chunk summaries and the instructions for combining them. It travels as a single user message under its own system prompt.

```python
response = client.messages.create(
    model=model,
    max_tokens=max_tokens,
    system="You are a legal expert that summarizes notes on one document.",
    messages=[{"role": "user", "content": final_summary_prompt}],
)
return next(block.text for block in response.content if block.type == "text")
```

The return line checks each content block's type and hands back the text of the first block whose type is `"text"`. A port should select by type in the same way.